A legal operations manager has approval to link Claude to his department's tools and must decide which ones to list in the request to IT. He asks what another in-house team chose.

Anthropic's own lawyers provide an example. As of the company's December 8, 2025 article on how its legal team works with Claude, the team had connected Claude to four sources: Google Drive, JIRA tickets, Slack messages and Google Calendar. The connections ran through MCP (Model Context Protocol), which allows information from other systems to be pulled into Claude. Together the four cover documents, tickets, conversations and schedules. Anthropic's explanation for connecting them was that pulling in all this information means surfacing the right context at the right time.